End trimming, meaning the removal of `thinking` blocks from the oldest or newest end of a Claude API history, has a limited price under preserved thinking. The reasoning inside the removed blocks is lost, but the blocks left behind keep passing the check that the API runs on replayed thinking. Removal from the middle behaves differently. It opens a gap in the sequence, and every thinking block positioned after that gap becomes invalid. An assistant turn whose `tool_use` still awaits its `tool_result` should keep its thinking even when the end is trimmed.